Three functions are sketched on a whiteboard at a furniture maker: add a label to a claude.ai project, edit a label, delete a label. The developer goes looking for three matching SDK methods.

For project tags in Claude Enterprise (Admin API, in beta for eligible organizations), one method does all three jobs. `client.beta.organization.apps.projects.tags.update` takes the project's ID and a `tags` map. Each entry pairs a tag key, which is the category being reported on, with a value. The map uses the tag key's name, such as `cost_code`, not its `tkey_` ID.

```python
import anthropic

client = anthropic.Anthropic()
project = "claude_proj_01KGp4eZNug9ri4kE35RSppq"
tags_api = client.beta.organization.apps.projects.tags

# Set or change
tags_api.update(project, tags={"cost_code": "CC-4410", "team": "research"})

# Remove
tags_api.update(project, tags={"team": None})
```

In this Python sample, the second call names only `team`, so `cost_code` keeps its value. Usage that occurs while `team` has no value stays untagged for that key in reports.